A workspace that needs a different encryption key can't swap out the one it has. Anthropic workspaces keep an attached key, with no way to detach or replace it, so the route is a new workspace created with the other key. Editing the key's definition in the Anthropic Terraform provider is no workaround: as soon as a single workspace uses an `anthropic_external_key` resource, that resource's `provider_config` is fixed.